**The six session rules of Binder Gauntlet's cluster guide**

Binder Gauntlet, the miniprotein binder design guide in Anthropic's anthropics/life-sciences repository, has a cluster route called Route B, in which Claude Code runs each GPU step as a batch job on Kubernetes or Slurm. Its cluster guide lists six rules for the user to paste into the first message of that session:

1. Stay in the box.
2. Name, label, and remove narrowly.
3. Bounded jobs only.
4. One job per tool per batch of candidates.
5. On failure, change something.
6. Pull back tables and selected models.

The guide marks the route as written down, not yet run on a customer's cluster.